**Q: I assumed Claude Cowork on mobile and web was a view-only companion to the desktop app. What can I really do there?**

It's far more than view-only. For Claude Cowork tasks that run in the cloud, desktop, web, and mobile all support:

- starting, steering, and reviewing tasks
- resuming a conversation from another device
- connectors
- skills and plugins
- previewing files Claude creates
- scheduled tasks
- projects

That list covers cloud tasks only. A task that stayed on your computer shows a banner saying it runs only there, and you have to keep working on that one in Claude Desktop.